**Single-credential methods on `client.beta.vaults.credentials`**

`retrieve`, `update`, `delete` and `archive` act on one credential in the beta Anthropic Python SDK. The first three use GET, POST and DELETE at /v1/vaults/{vault_id}/credentials/{credential_id}, and `archive` sends POST to that path plus /archive. `delete` returns a `BetaManagedAgentsDeletedCredential`; the others return a `BetaManagedAgentsCredential`. In every signature `credential_id` comes first and `vault_id` is keyword-only, meaning it must be passed by name. Only `update` accepts further keyword arguments (`**params`).

```python
# client is an SDK client
client.beta.vaults.credentials.retrieve(credential_id, vault_id=vault_id)
client.beta.vaults.credentials.update(credential_id, vault_id=vault_id, **params)
client.beta.vaults.credentials.delete(credential_id, vault_id=vault_id)
client.beta.vaults.credentials.archive(credential_id, vault_id=vault_id)
```